Judgment was what set Claude Opus apart for etoro, whose team chose Claude Opus 4.6 and Claude Opus 4.8 to write most of its new mobile app. The company's feeling is that Claude "has the best taste and decision-making capabilities." Those words belong to Yoni Assia, etoro's founder and CEO, as quoted in Anthropic's customer case study on the social trading and investing platform.